Protecting presidential campaigns and critical infrastructure is part of Stairwell's cybersecurity work, and Anthropic's case study singles out one Claude capability as having proven crucial there. It is the conversion of raw security data into accessible reports, which lets teams understand threats and respond to them quickly. The Stairwell case study calls this use of Claude Security Reporting.